**Runbook: retiring a Claude Managed Agents agent from a Go maintenance job**

Use this procedure when an agent (the persistent, versioned configuration that Claude Managed Agents sessions are started from) is no longer wanted and you would like a log of its history first. It relies on the `client.Beta.Agents` calls in the Anthropic Go SDK and assumes `agentID` holds the stored ID.

**1. Collect the version history.** Ask `Versions.ListAutoPaging` for an auto-paging iterator, passing an empty `anthropic.BetaAgentVersionListParams{}`. Each call to `iter.Next()` moves to another version, which `iter.Current()` returns. Two fields go into the log: the number in `Version` and the timestamp in `UpdatedAt`, rendered with `Format(time.RFC3339)`. Import `time` for that constant.

```go
var history []string
iter := client.Beta.Agents.Versions.ListAutoPaging(ctx, agentID, anthropic.BetaAgentVersionListParams{})
for iter.Next() {
    v := iter.Current()
    history = append(history, fmt.Sprintf("v%d updated %s", v.Version, v.UpdatedAt.Format(time.RFC3339)))
}
```

**2. Verify the listing before going further.** The loop itself returns no error value, so consult `iter.Err()` after it exits. Stop the job if that is non-nil.

```go
if err := iter.Err(); err != nil {
    panic(err)
}
for _, line := range history {
    fmt.Println(line)
}
```

**3. Archive.** The method is `client.Beta.Agents.Archive`, and its arguments are the context, the agent ID and an `anthropic.BetaAgentArchiveParams{}` value. This job discards the first return value and inspects the error.

```go
if _, err := client.Beta.Agents.Archive(ctx, agentID, anthropic.BetaAgentArchiveParams{}); err != nil {
    panic(err)
}
```

Note the difference in paths: listing goes through the nested `Agents.Versions`, while archiving is called directly on `Agents`.